**Q: I'm new to the Zoom Video SDK for Web. How do I listen for things happening in a session, and how do I stop listening later?**

Register a handler with `client.on`, passing the event name and a callback that receives the event's payload. To unregister, call `client.off` with the event name and the handler:

```javascript
// Register
client.on('event-name', (payload) => { /* handle */ });

// Unregister
client.off('event-name', handler);
```

Here `'event-name'` is a placeholder for a real event such as `connection-change` or `user-added`. Both calls are documented in the events reference for the Zoom Video SDK for Web, which belongs to the Video SDK skill of the Zoom plugin, a partner-built Claude plugin in Anthropic's knowledge-work-plugins repository on GitHub.